**If nobody has touched the on/off switch for Claude in a Slack channel, I assume it's off?**

It's on. In the Claude Tag API (beta, Claude Enterprise only), the boolean `enabled` setting controls whether Claude is on, and it resolves to `true` when no level sets it.

The levels, from nearest to broadest, are the channel, its workspace and your organization's Slack defaults, and the nearest one that sets `enabled` decides. A channel with no value of its own therefore follows its workspace, and then the Slack defaults. To turn Claude off in one particular channel, put this in that channel's `settings` object:

```json
{"enabled": false}
```